**Stat tile in Claude for Manufacturing artifacts**

The stat tile is a component of the Claude for Manufacturing artifact style guide that displays the one number that matters, large, with a plain line under it. It combines `.stat-figure`, `.stat-label` and `.stat-context`. The figure uses `--font-mono`, `--text-3xl` and `tabular-nums`. The guide says the context line is what makes the tile useful: "a number alone is not an answer."

```html
<div class="stat-tile">
  <div class="stat-figure">412 / 447</div>
  <div class="stat-label">Work orders joined</div>
  <p class="stat-context">35 unmatched, all inside a known export window gap.</p>
</div>
```